# Runbook: moving an existing plugin under pipeline control

Use this runbook when a plugin already exists and CI should now decide which version members are served. It applies to the Plugins API, which only Claude Enterprise organizations can use (Claude Console organizations and those with HIPAA readiness enabled cannot).

**1. Confirm eligibility.** The plugin has to be organization-owned and has to live in a `manual` marketplace. If its marketplace is synchronized from Git, stop here, because such a marketplace takes no uploads. Give the pipeline an Enterprise Admin API key with both `read:plugins` and `write:plugins`.

**2. Choose the version to serve.** List the history and keep the chosen version's ID:

```http
GET /v1/organizations/plugins/{plugin_id}/versions
```

**3. Wait for that version's content scan.**

```http
GET /v1/organizations/plugins/{plugin_id}/versions/{version}
```

A `content_scan` of `null` means the version was not scanned, so continue. Otherwise repeat the request at 30-second intervals while `content_scan.status` is `processing`. Scans mostly finish in about 1–2 minutes. The API imposes no deadline, so set one yourself, for example 15 minutes. Continue on `completed` with `pass` or `warn`. Resolve any other result before going further.

**4. Pin the plugin.** A pin holds members on one version while newer uploads are checked.

```http
POST /v1/organizations/plugins/{plugin_id}

{"served_version_id": "<the chosen version's ID>"}
```

Send this even when that version is already served, and even when an administrator pinned the plugin earlier in claude.ai. The request makes the pin one that was set through the API.

**Warning.** Pinning is permanent. From this point, uploads are stored but not served, and each build you want members to receive needs an explicit promotion with the same request. Repeat the request on every pipeline run: after a pin is set in claude.ai, a version that an administrator saves there might become the served version without anyone choosing it.